**Code review: a Managed Agents reconnect loop that never exits**

This TypeScript loop tails the event stream of a Claude Managed Agents session. Earlier code opened `stream` with `client.beta.sessions.events.stream(session.id)` and filled `seenEventIds` from `client.beta.sessions.events.list(session.id)`. The `handle` function is application code.

```ts
for await (const event of stream) {
  if (seenEventIds.has(event.id)) continue
  seenEventIds.add(event.id)
  handle(event)
  if (event.type === 'session.status_terminated') break
  if (event.type === 'session.status_idle') break
}
```

**Finding 1: the dedupe skips the exit checks.** Suppose the terminal event was already in the history response. When it arrives on the stream, `continue` jumps past both `break` lines and the loop hangs. Deduplication should wrap only `handle(event)`, so that terminal checks run on every event, seen or not.

**Finding 2: every idle event ends the loop.** Idle by itself doesn't establish that the turn has finished. The `stop_reason` on the latest idle event decides that, and the loop should break on `session.status_idle` only when `event.stop_reason.type` is something other than `'requires_action'`. The unconditional break on `session.status_terminated` is correct.

**Finding 3: not every stream event has an ID.** Live previews arrive without `id`, and the loop needs to skip them before it touches the set.

Revised loop:

```ts
for await (const event of stream) {
  if (!('id' in event)) continue
  if (!seenEventIds.has(event.id)) {
    seenEventIds.add(event.id)
    handle(event)
  }
  if (event.type === 'session.status_terminated') break
  if (event.type === 'session.status_idle' && event.stop_reason.type !== 'requires_action') break
}
```